**Q: A colleague told me Claude Code can show my uncommitted changes next to the conversation and keep the view current while Claude works. Did I hear that right?**

You did. The command is `/diff`, and it comes from `diff`, a built-in Claude Code mod. A mod is a plugin whose behaviour lives in a hooks module, and this one ships inside Claude Code.

Running `/diff` opens a pane beside the transcript with the session's uncommitted changes. They are laid out file by file, each file with its hunks. The pane refreshes as Claude edits files and runs commands, so it tracks the work as it happens. The mod's code is published in `mods/diff` of the anthropics/claude-code repository.